An engineering firm pays per running copy of a simulation program, which it deploys to Claude as a connector on each workstation. The license manager notices extra copies once the connector starts showing users pop-up questions.

The cause lies in how Claude Desktop on 3P, version 20.12914.0 or later, supports forms from a local (`stdio`) server in `managedMcpServers`. The first form-showing tool call after the app starts fails. From then on, each task, chat, and Code session that uses the server starts a process of its own, so the program runs more than once on the device. If a second process quits as it starts, Claude Desktop continues with the first one, and forms still fail.

Where a second process would do harm, as with these licenses, the administrator sets each tool that shows such a form to `blocked`. For a tool named `configure_run`:

```json
"toolPolicy": { "configure_run": "blocked" }
```